**Has anyone outside Anthropic said whether Claude's structured outputs helps with agents? I'd like to hear a customer's view.**

Chris Clark, COO of OpenRouter, gave one in Anthropic's November 14, 2025 announcement of structured outputs, the Claude Developer Platform feature that matches API responses to JSON schemas or tool definitions. Clark said: "Structured outputs have become a really valuable part of the agentic AI stack." His reasoning was that agents constantly ingest and produce structured data, so Anthropic's structured outputs "close a real gap for developers." He added that agent workflows "run reliably, every time," and that teams can focus on their customers rather than debugging tool calls.